An operations engineer watches her Model Context Protocol (MCP) server slow down because one buggy client asks "is it done yet?" in a tight loop and another launches jobs without pause. She has been restarting the process by hand. SEP-1686 (Tasks, created 2025-10-20) says that receivers, the side executing tasks, SHOULD implement rate limiting in four places:

- Task creation, to prevent resource exhaustion.
- Task status polling, done through `tasks/get`, to prevent denial of service.
- Attempts to retrieve results, done through `tasks/result`.
- Listing requests, done through `tasks/list`, to prevent denial of service.

Limits on polling and creation address her two clients directly, and the other two limits cover the remaining paths. These recommendations apply to the experimental tasks feature in the `2025-11-25` specification, which SEP-1686 preserves without later changes.